**Where is `ClaudeSDKClient` in the TypeScript Claude Agent SDK? I use it in Python for multi-turn chats and can't find the import.**

There isn't one. The TypeScript Agent SDK has no client object that holds a session the way Python's `ClaudeSDKClient` does. A session is the conversation history that the SDK saves to disk while the agent works: prompts, tool calls, tool results and responses. To carry it across turns in TypeScript, make a normal `query()` call for the first prompt, then add `continue: true` to the options of every later call:

```typescript
query({ prompt: "Now refactor it to use JWT", options: { continue: true } })
```

The SDK looks up the most recent session in the current directory and resumes it, so your code never stores or passes a session ID.